**Reference card: three request controls that are easy to confuse in computer use loops**

Long sessions with Claude's computer use tool (`computer_toolset_20260801`) often involve the three controls below. Each one solves a different problem.

| Control | Purpose | Limitation |
| --- | --- | --- |
| `cache_control` breakpoints | Keep prompt caching effective | Four per request |
| Tool result clearing | Save tokens without invalidating thinking | Cleared screenshots still count toward the Claude API's limits on image count and request size |
| `"drop_block"` (beta header required) | Have the API discard thinking blocks that screenshot pruning invalidated | Needs `thinking.type` of `"adaptive"` |

**Placing breakpoints.** Reserve one for the position after the system prompt and tool definitions. Spend up to three on the latest turns, putting each on the final `tool_result` block of its turn, and advance them with every new turn. In a batch action, where Claude makes several tool calls in one turn, extra breakpoints behave as one while each is counted against the four.

**Clearing tool results.** A loop that relies on clearing alone can still run into the image-count or request-size limit, so it needs another way to shorten its history.

**Dropping invalid thinking.** This applies when older screenshots must be pruned on a model with preserved thinking. Starting with the first pruned request and continuing on all later ones:

1. Send the beta header `thinking-binding-controls-2026-08-01`.
2. Set `thinking.type` to `"adaptive"`.
3. Set `thinking.block_binding.prefix_mismatch_behavior` to `"drop_block"`.

A `thinking.type` of `"disabled"` or `"between_tools"` is incompatible with `"drop_block"`. If your model accepts one of those types and you use it, delete all `thinking` and `redacted_thinking` blocks located after the earliest pruned screenshot in your own code.